Two or more one-time codes or push prompts for a single SSH connection are expected when Claude Desktop connects from Windows in a third-party (3P) deployment. From v4.16336.0, released on 2026-11-03, a connection holds at least two sign-ins open, which also means that a tight per-user login limit needs headroom. Remember password appears in the sign-in dialog and can be disabled. This behavior applies to connections made over OpenSSH.